**We'd like Claude to run a scheduled task overnight at our fund. My understanding is that on Claude Enterprise somebody with owner rights has to switch something on first. Have I got that right?**

You have. Anthropic's guide "The AI investment firm" says that on Enterprise plans, an owner turns on cloud sessions for the teams that need them. With cloud sessions on, scheduled tasks can run overnight with no one at a desk. So a team at your fund that wants unattended overnight runs should ask an owner of the Claude Enterprise plan to enable cloud sessions for that team.